**Q: Agility CMS plugin for Claude: what's in it?**

Six skills are included, each aimed at one kind of task in Agility CMS:

- `brand-voice` writes or reviews copy to match an organization's brand voice and guidelines.
- `build-frontend` builds or fixes a website front end that reads content from Agility CMS.
- `build-pages` explores and changes a site's page structure.
- `content-modeling` explains, designs or changes the structure of an Agility CMS instance.
- `edit-content` finds, creates, updates or translates content items.
- `get-started` confirms the connected account and helps the user pick an instance.

The plugin is listed in the Claude marketplace and uses the user's own Agility account permissions.